**Which Claude API call shows who in our organization uses the most tokens?**

For an organization on a Claude Enterprise plan, the Get Per-User Token Usage endpoint does that: `GET https://api.anthropic.com/v1/organizations/analytics/user_usage_report`. It returns token usage per user across a date range, ranked by the token metric you choose, and it needs an API key with the `read:analytics` scope.

It is one of the legacy Claude Enterprise usage and cost reports, so for a new integration use `GET /v1/organizations/analytics/usage` in the Usage and Cost Analytics API instead. The legacy report also counts only usage tied to a user account. Code Review usage and Claude Tag usage in Slack channels are left out.